**Terminal says `Goal ended by its own stop rule`. Does that mean the job is done?**

Not necessarily. Claude Code shows that message when a `/goal` reaches a limit or exit written into its completion condition, such as a clause like `or stop after 20 turns`. The goal ended because of the boundary you gave it, and the work itself may be unfinished.

Look at the reason printed under the message to find out what remains. To have Claude pick the work back up, set the goal again with a new limit:

```text
/goal all tests in test/auth pass and the lint step is clean, or stop after 20 turns
```

Setting a goal starts a turn immediately, so no extra prompt is needed.